The Wix connector for Claude includes seven tools for working with documentation. Five of them are search tools: SearchWixWDSDocumentation, SearchWixRESTDocumentation, SearchWixSDKDocumentation, SearchBuildAppsDocumentation and SearchWixHeadlessDocumentation. The other two are full-docs reading tools, named ReadFullDocsArticle and ReadFullDocsMethodSchema. All seven are among the 12 tools shown on the connector's Claude marketplace listing.